An engineer on a game-localization tool has a settings dropdown that lets producers pick the model behind an autonomous translation agent. She needs an allowlist so that nobody selects an unsupported ID.

Claude Managed Agents (beta), where an agent's definition includes its model, supports these twenty model IDs:

```text
claude-fable-5-2
claude-fable-5-1
claude-fable-5
claude-mythos-5-2
claude-mythos-5-1
claude-mythos-5
claude-mythos-preview
claude-opus-5-6
claude-opus-5-5
claude-opus-5
claude-opus-4-8
claude-opus-4-7
claude-opus-4-6
claude-opus-4-5-20251101
claude-sonnet-5-6
claude-sonnet-5-5
claude-sonnet-5
claude-sonnet-4-6
claude-haiku-5-5
claude-haiku-4-5-20251001
```

She can copy the list into her dropdown as written. Two entries carry a date suffix, `claude-opus-4-5-20251101` and `claude-haiku-4-5-20251001`, and the rest do not. In the Python SDK the chosen ID goes in the `model` argument of `client.beta.agents.create`, for example `model="claude-opus-5-6"`.